Step 0 of the policy-diff skill in Anthropic's claude-for-legal repository has Claude confirm that a rule is actually in force before comparing it against policy. The step names three red flags. First, the applicability or compliance date passed more than 30 days ago and there is no confirmation that it wasn't delayed. Second, the rule is more than 12 months old. Third, it is a politically contentious final rule, since major rulemakings are frequently challenged.